On her first day at a logistics firm, Aisha installs Claude Code and launches it, expecting to sign in. No sign-in step appears. The program prints two lines and closes:

```text
Unable to connect to Anthropic services
Failed to connect to api.anthropic.com: ECONNREFUSED
```

She has run into Claude Code's first-run connectivity check. During first-run setup, before it shows the sign-in step, Claude Code confirms that it can reach two hosts: `api.anthropic.com` and `platform.claude.com`. When either check fails, Claude Code prints the reason and exits, so reaching only one of the two hosts is not enough.

The second line names the host that failed and the reason, here a refused connection. Aisha can test that host from the same shell with `curl -I https://api.anthropic.com`.